Per-thread event lists, read from the start, are the basis for finding waiting calls after a reconnect in Claude Managed Agents with async tools (beta). List the session's threads first, then list the events of each one from the beginning. Resuming at the last event you read is unsafe, because an event can become readable later than one that follows it.